Overnight Claude Cowork routines are the second pattern that Anthropic sales leader Travis Bryant recommends to sales teams, and he suggests them for big strategic projects. His showcase example is a run that scored 4,000 accounts. He says the same shape works for TAM (total addressable market) sizing, account research, comp benchmarking, and anything historically deferred because no team had the hours for it. The prompt can be refined the next morning if needed.